**Q: Our team has been happily using Claude Sonnet 4.6 for a while, and my manager asked me what the newer Sonnet does better. Where is it supposed to have improved?**

Anthropic named four areas in which Claude Sonnet 5 made substantial gains over Claude Sonnet 4.6: reasoning, tool use, coding, and knowledge work. The claim is Anthropic's own and comes from its changelog announcement of Sonnet 5 (`claude-sonnet-5`), which also called the model its most agentic Sonnet yet.

For your manager, an accurate summary is that Anthropic reported improvements over Sonnet 4.6 in those four areas, and said that the resulting performance is close to Claude Opus 4.8 at a lower price.